**Q: We embed Zoom meetings in our web app. I assumed our JavaScript decides whether AI Companion runs, whatever the account has configured. Correct?**

A: No. According to the AI Companion Integration guide in the partner-built Zoom plugin for Claude (anthropics/knowledge-work-plugins), AI Companion features are controlled by meeting settings, and the Zoom Meeting Web SDK respects the account-level and meeting-level AI Companion settings. AI Companion is Zoom's set of AI features, such as meeting summaries and smart recording highlights. What the guide shows for the Web SDK is a check of whether AI Companion is available, using `ZoomMtg.getAICompanionStatus()`:

```javascript
// Check if AI Companion is available
const aiCompanionStatus = ZoomMtg.getAICompanionStatus();
```